A developmental biologist is hunting for a scarce progenitor cell type in embryonic tissue. He must clear out empty droplets and debris but fears that an aggressive cutoff on reads and genes would erase the cells he came for.

The scverse QC guidelines in the single-cell-rna-qc skill of Anthropic's bio-research plugin recommend setting bounds in MADs (Median Absolute Deviations, a measure of spread around the median). For count depth, the total UMI/reads per cell, they recommend 5 MADs on log-transformed values. This is very permissive, to retain rare populations, yet catches extreme outliers such as empty droplets and debris. The log transform handles the typical right-skewed distribution. For gene counts per cell, the recommendation is likewise 5 MADs on log-transformed values, where the transform normalizes the distribution. He should apply both, since gene-count filtering is most informative when combined with count filtering.